**I found a file called "Phone API Service Pattern (Migration-Safe)" in the Zoom plugin. What is it trying to achieve?**

That file is an example in the phone skill of the Zoom plugin, which lives in the partner-built folder of Anthropic's knowledge-work-plugins GitHub repository. The plugin helps Claude plan, build and debug Zoom integrations. The example sets out three goals. The first is to isolate OAuth token usage to server code. The second is to support the current call history/call element model. The third is to keep compatibility with old payload fields while migrating. It pursues these goals with a small JavaScript service that has two functions, `getCallHistory` and `getCallElement`, followed by short operational notes.